Starting over after a Claude refusal looks like the simplest retry: send the same conversation to a different model and discard the partial output. If the refused request had already used server tools, though, the fresh attempt may execute them a second time, with a second charge. Avoiding that means passing the partial response along as a final assistant message so the new model continues it, which the Messages API's fallback credit beta allows when the refusal's `fallback_has_prefill_claim` is `true`.